**Practice problems: building an eval for a Claude app**

An eval runs a Claude-powered app on example inputs and grades the outputs. The `claude-api` skill's `/claude-api build-eval` command builds one through an interview.

**Problem 1.** A user has revised the proposed grading method four times and finally writes, "OK, that last tweak is good." What should happen before building starts?

*Answer.* The complete final method is restated in one message and confirmed one more time. Over several rounds, both parties easily lose track of what they agreed. The same applies when the inputs take several rounds.

**Problem 2.** The interview must settle where the inputs will come from. How is the question put?

*Answer.* It is asked as multiple choice, with the suggested option first and marked "(Recommended)". Grader type, the definition of "good" and the relevant guardrails are handled the same way, so the user can accept defaults in seconds or override a specific one.

**Problem 3.** A repository has its own conventions for scripts and tests. Should the eval reorganize them around a preferred framework?

*Answer.* No framework is imposed. The existing structure is read first, and the eval is fitted into it.

**Problem 4.** One eval is neatly structured, but its owner finds the inputs unfamiliar. Another is a rough script whose owner recognizes the cases as the ones that matter and agrees that the grades measure the right thing. Which is better?

*Answer.* The second is better. The owner's recognition of the inputs and agreement with the grades count far more than the eval's exact shape.